**Q: I figured the newer Opus models would cost more than Claude Opus 5. What do Opus 5.5 and 5.6 actually run on the Claude API?**

They cost less than Claude Opus 5 on every rate. Claude Opus 5.6 and Claude Opus 5.5 share one price list, shown here in USD per million tokens with Opus 5 for comparison:

- Base input is $4, against $5 on Opus 5.
- A 5-minute prompt cache write is $5, against $6.25.
- A 1-hour prompt cache write is $8, against $10.
- A cache hit (reading a cached prompt prefix) is $0.20, against $0.50.
- Output is $20, against $25.

Cache hits fall the most in proportion, because Opus 5.6 and Opus 5.5 price them at 0.05x base input while Opus 5 uses the standard 0.1x.